Omar, a systems administrator, is a participant in the Agent Battle workshop. Browsing the cloned project, he finds code for a scoreboard and an admin page and wonders whether he has to start it before his Minecraft runs can be scored.

He does not. The `event/` directory in `agent-battle/`, part of Anthropic's `anthropics/cwc-workshops` repository, is the shared event server. It has four parts: the leaderboard, the wiki MCP (which gives an agent a `lookup()` tool when attached), the bot relay and the admin panel. Facilitators, the people hosting the session, deploy it. Participants don't run it themselves. In solo mode, `setup.sh`, the participant launcher, starts a local one.

At a hosted session, Omar's bot connects outbound to that server. `setup.sh` reads its URL from `.env.event`. If the host announces a new URL mid-session, `git pull` picks it up, or Omar can override it with `export EVENT_URL=...`.